A plant-nursery catalog importer tells Claude what shape its answer should take by passing a hand-written dictionary to one of the SDK's helper methods. The developer assumed helper methods were exempt from upgrade work, yet this call breaks.

Structured output means asking for the reply in a defined format. In the `anthropic` Python SDK 1.x, a format given as a raw dict moves from `output_format` to the `format` key of `output_config`, everywhere, helper methods included:

```python
# plant_format is the raw format dict
old_kwargs = {"output_format": plant_format}               # 0.x
new_kwargs = {"output_config": {"format": plant_format}}   # 1.x
```

One form is untouched: passing a model class to a helper, as in `output_format=Model`, keeps working as written. A search for `output_format` therefore needs reading hit by hit, with dict values moved and model classes on helpers left alone.